**Design note: why MCP chose URL mode elicitation**

Elicitation is the Model Context Protocol (MCP) client capability that lets a server ask the user for information. SEP-1036, a proposal created on 2025-07-22, added a `url` mode in which the user goes to a URL in the browser and the interaction bypasses the MCP client. The proposal has Final status and stands as a historical record of the accepted design, so the current MCP specification is the authority on present requirements.

Community discussion in #475, #234 and #284, and in the #auth-wg working group on Discord, identified four needs:

- collecting credentials securely without exposing them to the client
- external authorization patterns that are separate from MCP authorization
- support for payment and subscription flows
- clear security boundaries and trust models

Two other designs were considered and rejected. The first was token passthrough, in which the MCP client's token is simply handed on to an external service. MCP's Security Best Practices document the security concerns with it. A variant in which the client obtains additional tokens and passes them to the MCP server failed for the same reason.

The second was a capability made only for external (third-party) authorization with OAuth. The authors preferred URL mode elicitation because it is more general and supports multiple use cases.

The accepted design works inside the existing MCP authorization framework and does not affect MCP authorization. It follows the Security Best Practices on token handling, and it keeps two concerns apart: authorization between client and server, and authorization between the server and a third party.